**Design note: where waiting time comes from in a Claude support agent**

Four design choices affect how long a customer waits, or seems to wait, when chatting with a support agent built on the Claude API. Two of them change the actual time, and two concern how that time is experienced.

*Delivery of long answers.* If a reply is shown only after it has been generated in full, the customer sees nothing until the end. Streaming sends the answer in pieces while it is being produced, so reading starts early. This shortens the perceived response time, and for potentially lengthy replies it can raise engagement and satisfaction.

*Model selection.* More advanced models may come with a higher base latency. Because a progressively displayed answer softens the effect of longer processing, streaming sometimes makes such a model workable for chat. This holds in some cases only, so it should not be assumed for every deployment.

*Routing.* An intent classifier is a separate step that examines the customer's initial query and sends it to the right specialized conversation. It is worth considering when the chatbot's tasks are incredibly varied. Its cost is an additional call to Claude, which can increase latency.

*Caching.* The HTTP service that sits between the chat interface and Claude can implement caching. Doing so can speed up responses and cut down on API calls that do not need to be made.

| Choice | Possible effect |
|---|---|
| Streaming | Shorter perceived wait |
| More advanced model | Higher base latency, mitigated in some cases by streaming |
| Intent classifier | One more Claude call, possibly more latency |
| Caching in the service | Faster responses, fewer unnecessary calls |